A public library's app has Claude write short blurbs recommending books to readers. The head librarian reviews a trial batch of graded blurbs and objects to exactly one: a blurb that gave away the ending received a high score. The developer would like to call it an outlier and start the full run.

Under the build-eval workflow for Claude-powered apps, that single disagreement means the rubric, the written criteria that the grader applies, is not ready. The developer revises it, perhaps adding a checkable claim such as "the blurb does not reveal the ending," and then grades a fresh batch for the librarian to read. The cycle repeats until the librarian's judgment and the grader's scores line up. Once they do, the developer asks for an explicit yes on the final version of the rubric.